An engineering manager is rewriting her team's policy on how quickly security fixes must be installed. The team runs a customer portal that anyone can reach online, and she needs a specific deadline to put in the document.

Anthropic supplies numbers in "Preparing your security program for AI-accelerated offense," under its advice to reduce time-to-patch on internet-exposed systems. It recommends patching internet-facing applications within 24 hours of an exploit becoming available. For other vulnerabilities, the recommended time is within days.

The 24-hour clock starts when an exploit becomes available, so her policy should name that trigger for the portal. The short deadline follows from Anthropic's observation that AI models excel at reversing a patch into a working exploit, which shrinks the window between a patch's publication and an exploit's arrival.